Exa MCP is the only server in the AI & ML group of `mcp-servers.md`, the reference file of the claude-automation-recommender skill in the claude-code-setup plugin (anthropics/claude-plugins-official). The file lists this Model Context Protocol (MCP) server as best for web search and research. It recommends Exa MCP for research tasks that need current information, for competitive analysis such as market research, and for documentation gaps where examples have to be found.